A freelance developer let Claude Opus 4.8 design her personal portfolio with almost no direction and loved the result. She then tried the same hands-off prompt for a client's payments dashboard, and the transaction tables arrived looking like a magazine spread.

Both pages got the default house style of Claude Opus 4.8: a warm cream background, serif display type, italic word-accents and a terracotta or amber accent. That look reads well for editorial, hospitality and portfolio briefs. It fits poorly on dashboards, dev tools, fintech, healthcare and enterprise apps, and a payments dashboard falls under two of those categories.

For the client's project she should override the default on purpose. She can give Claude Opus 4.8 a concrete spec with exact colors and typography, or ask it to propose several visual directions before building.